`/compact` summarizes earlier turns of a Claude Code conversation, and `/clear` starts the conversation over. One of them is required when `/context` reports `Context exceeds` and auto-compact is off. Run `/compact` in the session if the warning names it, or run `/clear` to begin again. Until one of the two has run, each message fails: an interactive session shows `Context limit reached`, and `-p` output shows `Prompt is too long`.